Version 0.1.0 of the Anthropic Terraform provider was the provider's initial public beta release, dated 2026-12-03. The provider, installed from the Terraform Registry under the source address `anthropics/anthropic`, manages an Anthropic organization and Claude Managed Agents resources as code. Version 0.2.0 followed it on 2026-12-15.

```hcl
source = "anthropics/anthropic"
```